**Q: No restore needed, just a clean redeploy of 0.17.0. Does that mean workspace cleanup can go back on right away? Self-hosted Claude Managed Agents.**

No, the release number alone rules it out. Idle cleanup deletes a session's `/workspace` files after a set idle time, and on 0.17.x or earlier it can delete files that you still need. Leave it disabled for as long as self-hosted Claude Managed Agents runs one of those releases: `dispatcher.retentionDays` stays at `0` on Kubernetes, and `CMA_SANDBOX_WORKSPACE_KEEP=0` stays in `.env` on Docker Compose. The limit returns only after you upgrade again. Until then, idle sessions keep their files, so watch disk space. Before you put the limit back, copy the files that you want, because days with cleanup off count as idle time.